**Before I adopt it: what style of API does Anthropic's Java SDK have, and is it blocking only?**

It is not limited to blocking calls. The Anthropic Java SDK supports both synchronous and asynchronous operations against the Claude API.

For creating requests, it follows the builder pattern. You call a static `builder()` method, chain one method per setting, and finish with `build()` to get the request object. Here is a Messages request assembled that way and then sent synchronously with an existing `AnthropicClient` named `client`:

```java
MessageCreateParams params = MessageCreateParams.builder()
    .maxTokens(1024L)
    .addUserMessage("Suggest a name for a chess club")
    .model(Model.CLAUDE_OPUS_5_6)
    .build();

Message message = client.messages().create(params);
```

Manual client setup reads the same way, starting from `AnthropicOkHttpClient.builder()` and ending in `build()`.